**Seeing which requests belong to one question**

Tomasz runs the LLM gateway that his company's Claude Code traffic passes through. His logs show a long stream of requests, and he would like to know which of them were sent to serve the same thing a developer typed.

Claude Code 2.1.283 added the header `x-claude-code-prompt-id` for this purpose. It joined the gateway hint headers, and it lets an LLM gateway group the requests that serve one user prompt.

The header is opt-in, so Tomasz has to enable the gateway hint headers for Claude Code with an environment variable:

```bash
CLAUDE_CODE_GATEWAY_HINT_HEADERS=1
```

Once that variable is set on Claude Code 2.1.283 or later, his gateway can read `x-claude-code-prompt-id` and use it to gather the requests behind each prompt.